At least 30 days of advance notice was what Anthropic promised Enterprise admins before anything would change for their organizations. The promise came on September 16, 2026, alongside a statement that the Team and Free plans would be included soon, after Pro, Max, and Ultra. Both statements concerned the merger of chat and Claude Cowork, Anthropic's formerly separate space for bigger work, into one Claude.